A portfolio manager in a hurry has company research and a financial model but no valuation yet. He asks Claude to draw whatever charts it can now and leave dummy images for the rest.

The Task 4 (Chart Generation) reference of the initiating-coverage skill, in Anthropic's anthropics/financial-services repository, rules this out. It says: "DO NOT START THIS TASK UNLESS TASKS 1, 2, AND 3 ARE COMPLETE". Those tasks are company research, financial modeling and valuation analysis. The reason given is that starting without their outputs will result in incomplete charts.

When any of the three is unfinished, Claude is instructed to stop immediately and tell the user which tasks need to be completed first. Here that would be Task 3. The reference also forbids both workarounds: "Do not attempt to create placeholder charts or skip charts due to missing data."